Claude Startups members can get a $1,000 credit for the first-party Claude API, according to the Claude changelog entry of October 6, 2026 that expanded the program's member benefits. The credit is one-time, so it does not recur, and it comes through the Claude Console. It is one of four benefits in that entry, which also covers the Claude Team plan, partner offers, and office hours.